**My reading is that even with sec-default protecting skill text in Claude Code, a user's plugin could still swap which skill gets called. Have I got that right?**

You have. At `session.append`, the sec-default mod holds a skill's body as a call of the Skill tool hands it over, and that hold only stops rewording of the row in transit. A person's `tool.call` hook can still answer for a Skill call or swap `input.skill`, as it can for any tool. An organization that wants to close that route uses `allowManagedModsOnly`; the hold on the row does not close it.